An accounting firm wants to automate a month-end chore: download a statement from a bank's website, open it in an installed spreadsheet program, and key totals into an old desktop ledger application. The developer first reaches for web automation, then notices that two of the three steps happen outside any webpage.

On Claude Platform, a task that needs a whole desktop calls for the computer use tool. The browser use tool (`browser_toolset_20260801`) is meant for tasks that stay inside webpages, and this chore doesn't.

The two tools also perceive things differently. The computer use tool works through screenshots and coordinates alone. The browser use tool additionally gives Claude the page's structure, including the accessibility tree, elements, forms, and tabs. If the firm later moves to a web-based ledger and the whole job happens in webpages, browser use becomes the fitting choice.